**I come from antibody engineering. Can I just apply TAP-style developability rules to my miniproteins when I use binder-gauntlet?**

Not according to the skill. Binder-gauntlet, in Anthropic's anthropics/life-sciences repository, states that there is no validated computational developability gauntlet for miniproteins and that antibody rules such as TAP do not transfer. Its principle is to give a pass or fail only where the literature provides a threshold. For everything else it reports values against references: it shows the descriptors, compares them to reference proteins if any are available, and does not invent cut-offs. Its file `references/thresholds.md` records where every pass mark comes from.